An aquarium's operations team drafts feeding and tank-maintenance schedules with Claude. Its developer writes a rollback note for an upcoming change: "If we don't like it, we flip the settings back and everything stored disappears."

For Enterprise Frontier Safeguards (EFS), in beta on Claude Platform, that note needs correcting. Once the organization gets access, workspaces that are configured to retain data may keep copies of API requests and responses. This holds whether the data sits in Anthropic-managed storage or in the customer's own bucket, and it follows from getting access, so it isn't limited to the workspaces planned for EFS. Reconfiguring a workspace or the organization afterward doesn't remove copies already kept. The developer should review which workspaces retain data before an Organization Admin accepts the terms.